**Consistent customer incident documents across support shifts**

Different support leads cover different shifts, yet the review customers receive can be the same kind of document every time. In Claude Cowork, that consistency comes from having the team run one saved set of standards: the template, the tone guide and the language for SLA (service-level agreement) credits. Those standards live in a custom skill you created, such as `/incident-review`, which you share with your teammates.